On Claude 4.6 and earlier models, the definition of the bash tool, Claude's client tool for requesting shell commands, accounts for 244 additional input tokens in each request. That is lower than the 325 tokens that Claude 4.7 and later models and Claude Mythos Preview use for it. The per-model tool use system prompt, which accompanies any request that has a tool, is counted in addition to the 244.